The context window has to hold Claude's thinking as well as the rest of a conversation on the Claude API. Thinking, the reasoning that Claude does before it answers, counts against that window. Tool loops make this more noticeable: a loop is one assistant turn across many requests, and on every Claude model the thinking from earlier requests of the turn stays in the context.